**Was RileyBot built on Claude from day one?**

It wasn't. When RileyBot launched, the K-12 learning assistant used one of OpenAI's GPT models. According to Anthropic's customer case study, the team soon discovered insufficient safety measures for younger students. It subsequently found a compliant solution in Claude. Two things made Claude stand out in that account: its robust safety focus, and Anthropic's willingness to engage on educational use cases. The case study doesn't name the specific GPT model or the Claude model involved.